**`inferenceModels[].prefer1m` in Claude Desktop**

`inferenceModels[].prefer1m` is a boolean subfield of an entry in the `inferenceModels` list of Claude Desktop's managed configuration. It was introduced in v1.21459.0 on 2026-07-14. The subfield makes the model's 1M-context variant the default picker selection, and it comes with a condition: this applies when that model is the default entry. Because it is a subfield, an administrator sets it on an individual model entry and not as a top-level key.